**We trimmed our Claude IP allowlist this morning and the MCP tunnel still works. Does that prove we kept the right addresses?**

Not yet. A Claude Enterprise MCP tunnel client that is already connected isn't affected by an allowlist change until its next connection, and that happens within 24 hours. Anthropic checks the egress address when a client connects and when setup runs, so a tunnel that is healthy now may simply be on a connection made before your edit.

Allow up to 24 hours before drawing a conclusion. If you removed an address that the tunnel needs, the client will log `HTTP 403 Forbidden` at that next connection, and an Owner or Primary Owner must add it back.